**`auto`, the default policy for agent and MCP toolsets on Amazon Bedrock**

`auto` is the permission policy that the agent toolset (the built-in tools) and MCP toolsets receive in Claude Managed Agents on Amazon Bedrock (beta) when their `default_config` field sets none. With `auto`, a tool call has three possible results: it runs without your approval, it waits for your approval, or it is denied. Where `auto` isn't available, these toolsets default to `always_ask`, and each call waits for approval. Java and PHP spell the field `defaultConfig`; C# and Go use `DefaultConfig`.